**I'm a team lead, not much of a coder. Is there a screen where I can change a workspace's rate limits?**

Yes, the Claude Console has one, so the Rate Limits API isn't required. Open the Rate limits page in the Console (`https://platform.claude.com/spending/rate-limits`), pick the workspace from the **Workspace** dropdown menu, and click **Edit** next to the model whose limits you want to change.

The value you enter is a workspace override, and the lower of that override and the organization-level limit is the one that applies. The Rate limits page shows the same information that the Rate Limits API returns. The API is the better fit when provisioning automation should set and clear each workspace's limits from code instead of someone editing them in the Console.